**Version, logs and collections in the Zoom Video SDK for Linux**

Reading the SDK version and exporting a log both produce a `const zchar_t*` in the Linux Zoom Video SDK, through `getSDKVersion()` and `exportLog()` respectively. Clearing the exported logs is different in its return type: `cleanAllExportedLogs()` gives back a `ZoomVideoSDKErrors` value. These three calls are made on `IZoomVideoSDK`. For collections, the SDK's vector class is named `IVideoSDKVector`.

```cpp
void utilities(IZoomVideoSDK* sdk) {
    const zchar_t* version = sdk->getSDKVersion();
    const zchar_t* log = sdk->exportLog();
    ZoomVideoSDKErrors result = sdk->cleanAllExportedLogs();
}
```